**Q: A colleague told me that the NDA part of Anthropic's legal plugin can also help us turn down an NDA request, not just send out our form. Is that right?**

Yes. The legal-response skill in Anthropic's Legal Productivity Plugin, run as `/legal-response nda` or `/legal-response nda-request`, covers four kinds of response about non-disclosure agreements (NDAs). They are sending the organization's standard form NDA, accepting a counterparty's NDA with markup, declining an NDA request with an explanation, and NDA renewal or extension.

For NDA templates, the skill lists four key elements: the purpose of the NDA, a summary of standard terms, execution instructions and timeline expectations. Generated responses are not legal advice and should be reviewed by qualified legal professionals before they go out.